**I'm the admin for our Amazon Bedrock ZDR request. I'm already logged in to the Verification Portal and the AWS account was linked months ago, so there's nothing left for me to do, right?**

You still have to go through the steps, and you have 10 minutes from when the Verification Portal opens:

1. Sign in to the chosen organization, even though your browser is signed in.
2. Link the AWS account again, even though it's linked to this organization. Select **Customer use** if asked what the account is for.
3. Accept the **Platform Zero Data Retention terms**.

Only the third step can drop away. If your company has already accepted those zero data retention (ZDR) terms, linking the account is sufficient.